A freelance developer, Tomasz, is building a language-practice app in which a learner chats back and forth with Claude about a trip to the market. He expected that once a learner began talking, the Anthropic API would keep track of the dialogue for him, and he left that part out of his estimate.

That work belongs in the estimate. A multi-turn conversation, meaning one where later messages depend on earlier ones, has to be managed by the developer, because the Anthropic API keeps no history between requests. Tomasz handles the conversation state in his own code: he holds a list of everything the learner has said and everything Claude has answered, and he sends that whole list with each request. Claude can then draw on the earlier context, such as the fruit the learner asked for three turns ago.